**How do I wrap the Bash commands and hooks that Claude runs?**

*I set up the process launcher variable thinking it would intercept every shell command Claude executes for me in Claude Code. Isn't that what it's for?*

That is a different variable's job. `CLAUDE_CODE_SHELL_PREFIX` is the one that wraps the shell commands Claude runs on your behalf in Claude Code. Examples include Bash tool calls, hooks, and the commands that start stdio MCP servers.

`CLAUDE_CODE_PROCESS_WRAPPER`, the launcher variable you set, applies to Claude Code's own processes, such as the background service and agent view sessions. You can't simply point the shell prefix at your existing launcher, either. A `CLAUDE_CODE_SHELL_PREFIX` wrapper receives each command as one shell-quoted string in `$1` and re-evaluates it, so it needs a script written for that input.